# Troubleshooting: cost figures from the Claude Agent SDK look wrong

## The session total is too high after resuming

**Cause:** the app sums `total_cost_usd` over `query()` calls that resume one session. When its process exits normally, Claude Code writes the session's totals into the transcript, and a later call that resumes or forks the session gets them restored. Every result therefore already contains the earlier spend, and adding results counts it twice.

**Fix:** take the latest result as the session total.

## A resumed call shows no earlier spend

**Cause:** check the Claude Code version. Before v2.1.277, resuming a session through the SDK or `claude -p` started the totals at zero, and each call's results covered that call alone.

## One model's cost looks implausible

Print the per-model breakdown from the `modelUsage` map on each result message. In TypeScript:

```typescript
if (message.type === "result") {
  for (const [modelName, usage] of Object.entries(message.modelUsage)) {
    console.log(
      modelName,
      usage.costUSD,
      usage.costBasis,
      usage.inputTokens,
      usage.outputTokens,
      usage.cacheReadInputTokens,
      usage.cacheCreationInputTokens
    );
  }
}
```

The `costBasis` field, which requires Claude Code v2.1.246 or later, tells which price table priced the model's most recent request:

| Value | Meaning |
| - | - |
| `list` | List price was applied |
| `managed` | A `modelPricing` table was applied |
| `unknown` | Neither one matched the model ID |

## The numbers differ from the invoice

Both `costUSD` and `total_cost_usd`, including a session total, are client-side estimates and not authoritative billing data. They can drift from the billed amount when pricing changes, when the installed SDK version does not recognize a model, or when billing rules apply that the client cannot model.